Someone who holds the Primary Owner or Owner role in a Claude Team or Enterprise organization can tell members where to send questions about seats, access, and organization-managed features. Those two roles, on those two plans, are the ones given control of the setting that does this, which is called the internal help contact.